**When a plugin's language server starts**

The language server of a Claude Code code intelligence plugin starts the first time Claude edits a file with one of the plugin's extensions. The plugin tells Claude Code which extensions it handles and which command launches the server. With `pyright-lsp` installed, for example, Claude's first edit to a file whose extension that plugin handles is what starts the Python server. This applies to terminal sessions; cloud sessions don't start plugin language servers.